`plugin_name_taken` and `skill_name_taken` are the two name-conflict codes of the Plugins API for Claude Enterprise organizations, and both come with status 409. The first means that the marketplace already holds the plugin name, and `details.plugin_id` gives the holder. The second means that a plugin in the library marketplace has a skill named like an organization skill, which `details.skill_name` names. The code appears in `error.details`:

```json
"details": {
  "error_code": "plugin_name_taken",
  "plugin_id": "plugin_01Hq3vX8kZcN2mB7pR4tY9wL"
}
```